Halima's client never fetches more than the first batch from her new Model Context Protocol (MCP) server. Reading the raw messages, she sees that she put the continuation token at the top level of the reply, next to `id`.

In an MCP paginated list response, that token is called `nextCursor` and sits inside `result`, beside the page of items. This example follows specification version 2026-07-28, with the resource entries abbreviated:

```json
{
  "jsonrpc": "2.0",
  "id": "123",
  "result": {
    "resultType": "complete",
    "resources": [...],
    "nextCursor": "eyJwYWdlIjogM30=",
    "ttlMs": 300000,
    "cacheScope": "public"
  }
}
```

Here `resources` holds the current page, and `nextCursor` is an opaque string representing a position in the result set. The example's `result` also carries `resultType`, `ttlMs` and `cacheScope`. Halima moves her token into `result`, and includes it whenever more results exist.